Kindora, a funder prospecting platform for nonprofits, was started in April 2025 by Justin Steele and his co-founder Karibu Nyaggah, a business school classmate of 25 years. Before that, other nonprofit leaders had begun asking Steele to run funder matches for them, because his prospecting approach worked well. The two founders hired a developer to help move Steele's prototype toward a real product.